A release engineer wants a locked-down Claude Code job that reads the repository and runs the test suite, and she is afraid that refusing all approval requests would leave Claude unable even to open a file. She has started writing an allow rule for every directory in the project.

That work is unnecessary with the `dontAsk` permission mode, which denies calls that would otherwise prompt. Claude still runs actions that need no approval in Manual mode (config value `default`), such as file reads inside the working directories and read-only Bash commands. For the tests, she adds a narrow rule such as `Bash(npm test)` to `permissions.allow`. Most calls that `permissions.allow` rules or a PreToolUse hook approve also run in `dontAsk` mode. "Most" matters: some calls, such as reads from a network path, can't be approved that way.